**Reading the names of Zoom Team Chat granular scopes**

The Zoom plugin for Claude, kept at `partner-built/zoom-plugin` in Anthropic's knowledge-work-plugins repository on GitHub, contains a reference file called `skills/oauth/references/granular-scopes.md`. The file pairs Zoom API endpoints with granular OAuth scopes, the permission strings that each endpoint lists. Team Chat scopes are generally built as `team_chat:<action>:<resource>`. The action is read, write, update or delete, and many endpoints list a plain scope together with a second form that ends in `:admin`.

Custom emoji show the pattern clearly. Adding an emoji takes `team_chat:write:custom_emoji`, deleting one takes `team_chat:delete:custom_emoji`, and listing them takes `team_chat:read:list_custom_emojis`. Each of the three also exists with the `:admin` suffix, as in `team_chat:write:custom_emoji:admin`.

Two endpoints cannot be guessed from the pattern alone. The first is the search of a user's or an account's channels. Its action is write, not read, so the scope is `team_chat:write:search_channels` or `team_chat:write:search_channels:admin`.

The second is the search of company contacts. It sits in the Team Chat group of endpoints but carries the prefix `contact`, which gives `contact:read:list_contacts` or `contact:read:list_contacts:admin`. The neighboring contact endpoints keep the usual prefix: getting a user's contact details uses `team_chat:read:contact`, and listing a user's contacts uses `team_chat:read:list_contacts`. The strings `contact:read:list_contacts` and `team_chat:read:list_contacts` differ only in their prefix, yet they belong to different endpoints.